Support analyst Jamal applied the same machine-wide git setting to twenty Windows laptops. Nineteen now load the company's plugin repository. The twentieth belongs to a data scientist who has a second copy of git, bundled with another tool, and it still fails.

On a Windows device with more than one git, Claude Desktop on 3P runs the first `git` on the user's `PATH` when it clones a git plugin marketplace (a repository with a `marketplace.json` plugin catalog). Each git installation reads its own system-level file, so Jamal's setting may have landed in the other installation's file.

He runs this in the user's terminal on that device:

```powershell
git config --system --show-origin --list
```

The output lists the system-level settings of that first `git`, each with the path of the file that holds it. If his setting is absent, it needs to go in the file which that `git` reads.